**`memory_20250818`**

`memory_20250818` is the identifier of the native memory tool in the Claude API. It lets Claude store and retrieve information across conversations through a directory of memory files. The interface consists of full file operations, not key-value lookups: Claude can view, create, edit, delete and rename files instead of only saving and loading a string under a key. The tool is client-side, so the developer's application supplies the file backend.